`/v1/deployments/{deployment_id}` is the path for one specific deployment in the beta Deployments API of the Claude API, where `{deployment_id}` stands for that deployment's identifier. It accepts two methods. A GET request is the Get Deployment operation and retrieves the deployment. A POST request is the Update Deployment operation and changes it.

```http
GET /v1/deployments/{deployment_id}
POST /v1/deployments/{deployment_id}
```